**Do I need two request builders for `claude-fable-5-2` and `claude-mythos-5-2`?**

*Our Claude API wrapper keeps one config class per model. Should these two get separate classes?*

One class covers both. `claude-fable-5-2` is Claude Fable 5.2 and `claude-mythos-5-2` is Claude Mythos 5.2, and the two models have the same capabilities. A request that is valid for one follows the rules of the other, and they treat thinking blocks identically, so only the model ID has to vary. The two real differences sit outside the request body. The first is availability: Claude Mythos 5.2 is open only to organizations verified through Anthropic's verification programs. The second is rate limits, which are pooled differently for each model.